Three different questions about Claude Tag's Slack channels lead to three different pages. For spend by channel together with the limit on each channel, go to the Usage page. For a read-only view of channel spend that also counts promotional-credit usage, which Usage displays as $0.00, go to the Analytics page. For a complete list of where Claude Tag has been added, including channels with no spend at all, open the Channels tab under Claude's access, which fills in automatically.